**Q: A script's code has run to the end in my Claude Managed Agents session with async tools. That means the script is finished, right?**

Not necessarily. With async tools (beta), the agent calls tools through short scripts that run on Anthropic's servers, and "open" has a precise meaning for both pieces:

- A call is open until it has a result.
- A script is open until the server ends it, or until its code has completed and none of its calls is open.

So a script whose code has completed stays open if, say, a deploy call that it made still has no result. It stops being open once that call gets its result, or once the server ends the script.